**`analytics-usage-cost-2026-08-24`: the beta value a Claude Enterprise client adds**

`analytics-usage-cost-2026-08-24` is the value of the `anthropic-beta` header that the Usage and Cost Analytics API, a beta API, expects on every request:

```
anthropic-beta: analytics-usage-cost-2026-08-24
```

For a Claude Enterprise integration that has been calling the legacy `usage_report`, `cost_report`, `user_usage_report` or `user_cost_report`, no other header is new. The key already in use still authenticates. Pagination cursors follow the rules they followed before, and the organization-level rate limit is the same one. The SDK and the `ant` CLI send the header automatically.